# Worked example: a deploy-failure dashboard as a Claude Code artifact

A developer asks Claude Code for an artifact, a live web page published from the session to claude.ai:

```text
Build a dashboard artifact of last week's deploy failures by service and keep it updated as you investigate.
```

She then lists four additions. Each one meets a rule about how artifacts work.

**Polling the team's API.** She wants the page to refresh itself from an internal endpoint. The artifact's Content Security Policy (CSP) prevents that: `fetch`, XHR, and WebSocket calls to your own API all fail. For fresh data, the page can use MCP connector calls, which go through claude.ai so that claude.ai makes the network call itself.

**A logo and a helper script on the company server.** Neither loads. An image from your own server fails, and scripts from any host other than the six allowed public CDNs are blocked.

**Every failure record, plus a screenshot of the architecture.** Both raise the cost. Building an artifact consumes output tokens like any response, and a styled page uses more of them than plain terminal text would. Images embedded as data URIs weigh especially heavily, with inline CSS and JavaScript for controls also contributing. She asks instead for a summary of the records, a diagram in SVG, and no controls beyond those that she needs.

**A way to save the summary.** To let viewers save a file that the dashboard generates, Claude declares the downloads capability.